**Reducing ambiguity among similar tools**

Giving every action its own tool leaves Claude more similar options to choose among. Pull request handling is a typical case, where separate `create_pr`, `review_pr` and `merge_pr` definitions cover closely related work. The recommended design for Claude API tools merges them into a single tool and lets an `action` parameter say which operation to perform. This practice of consolidating related operations leaves Claude a set of tools that is simpler to navigate.